**Exercises with solutions: interpreting `fallbacks` rejections**

These exercises cover server-side fallback, the Claude beta feature (`server-side-fallback-2026-07-01`) that has the API retry a refused request on another model when the `fallbacks` field is set.

**Exercise 1.** A batch submission returns this 400 `invalid_request_error`. What happened, and where do you look?

```text
requests[41] (custom_id='review-0042'): The `fallbacks` parameter is not supported for batch requests.
```

*Solution.* A request in the batch sets `fallbacks`. The message locates it twice, by the index 41 and by the `custom_id` `review-0042`. The rejection applies to the whole batch, so remove the field from that request and from any other that has it.

**Exercise 2.** A colleague on Microsoft Foundry receives the message below and concludes that traffic went to the wrong platform. Is that conclusion supported?

```text
The `fallbacks` parameter is not supported for Azure AI Foundry requests.
```

*Solution.* No. "Azure AI Foundry" in this message is just a different name for Microsoft Foundry, the platform the colleague is already using.

**Exercise 3.** Can the colleague fix that error by adjusting the entries inside `fallbacks`?

*Solution.* No. Microsoft Foundry has no server-side fallback, so the field itself causes the 400 `invalid_request_error`. The colleague should drop it and use client-side fallback or write a retry of their own.

**Exercise 4.** On the Claude API, where the beta is available, a request using `fallbacks` returns a response that you can't explain. What do you give support?

*Solution.* Provide the request ID together with the `stop_details` from the response.